Dana runs a dog-grooming shop and has linked only her Square account to Claude. She wonders whether asking for an overview of the business is pointless until her books, calendar and email are linked too.

She can ask now. The business-pulse skill in Anthropic's small-business plugin builds its one-page snapshot, the pulse, from whatever connectors (links to outside tools) are connected, and it degrades gracefully when some are missing. One connector gives a partial pulse, and the full stack gives the full picture.

For Dana, Square supplies 7-day settlements, the sales trend and failed or pending transactions. The skill tells Claude to include only sections where real data exists, to omit headers for unavailable connectors, and never to invent or estimate numbers. On the default HTML page, unavailable connectors appear in one quiet appendix line.